**Newest versions have the narrowest reach: Opus, Sonnet and Fable**

The browser and computer use SDK toolsets let a Python or TypeScript program hand Claude a web browser or a desktop to operate. They are in beta through the Messages API on the Claude API, Amazon Bedrock, Claude Platform on AWS, both Claude Models on Google Cloud offerings (Anthropic managed and Google managed), and Microsoft Foundry (hosted on Anthropic or on Azure). In three model families, the highest version number is listed on fewer of these platforms than its predecessors.

In the Opus family, Claude Opus 4.8, Claude Opus 5 and Claude Opus 5.5 have no gaps. They appear on each platform, including Amazon Bedrock, Claude Platform on AWS and Azure-hosted Foundry. Claude Opus 5.6 has two gaps, Amazon Bedrock and Azure-hosted Foundry. It is supported on the Claude API, Claude Platform on AWS, the two Google Cloud offerings and Anthropic-hosted Foundry.

The Sonnet family has a single gap. Claude Sonnet 5 and Claude Sonnet 5.5 are supported throughout, and Claude Sonnet 5.6 is supported everywhere but Amazon Bedrock. Azure-hosted Foundry therefore lists Sonnet 5.6 while omitting Opus 5.6.

Fable differs because even its earlier versions have a gap. Claude Fable 5 and Claude Fable 5.1 are absent from Azure-hosted Foundry and present on the rest. Claude Fable 5.2 is absent from Azure-hosted Foundry as well, and Amazon Bedrock doesn't list it either.

| Model | Not listed on |
| --- | --- |
| Claude Opus 5.5, 5, 4.8 | (no gaps) |
| Claude Opus 5.6 | Amazon Bedrock, Foundry (hosted on Azure) |
| Claude Sonnet 5.5, 5 | (no gaps) |
| Claude Sonnet 5.6 | Amazon Bedrock |
| Claude Fable 5.1, 5 | Foundry (hosted on Azure) |
| Claude Fable 5.2 | Amazon Bedrock, Foundry (hosted on Azure) |